**Creating an agent on our self-hosted Claude Managed Agents server fails with a 400 that says `this server runs no workflows`. Is something broken?**

Nothing is broken. That error is the expected result when dynamic workflows (beta) are turned off on the server and you try to create an agent with this multiagent configuration:

```json
{ "type": "multiagent_20261001", "workflows": { "type": "enabled" } }
```

Operators send this request on purpose as a check. After adding `enabled: false` under `workflows:` in the settings file and applying the change, they try to create such an agent, and a `400` error that includes `this server runs no workflows` confirms that the feature is off. Dynamic workflows let an agent write a script that the server runs in the background to start many agents.